# Briefing: changing the platform packages of the Anthropic C# SDK

**Scope.** The Anthropic SDK for C# layers hand-written platform clients on top of generated code. This briefing gathers what the repository's `CLAUDE.md` asks of a contributor who changes packages such as `Anthropic.Bedrock` or `Anthropic.Aws`.

**Duplicated plumbing.** Request validation and URL rewriting are duplicated between Bedrock and Vertex. SigV4 signing exists in both `Anthropic.Aws` and `Anthropic.Bedrock`. This adds to the stable/beta duplication found elsewhere in the SDK, in pairs such as `AnthropicClientExtensions`/`AnthropicBetaClientExtensions` and `MessageContentAggregator`/`BetaMessageContentAggregator`. A fix usually has to reach every copy, so a signing bug found in one of the two packages calls for a look at the other.

**Consistency across SDKs.** Matching the other SDKs is the default for anything cross-SDK. The listed areas are environment variable and option names, header semantics, credential precedence, client-side policies like the non-streaming `max_tokens`/timeout guard, and helper shapes such as aggregation returning the non-streaming `Message` type.

**Configuration errors.** When a platform client can't resolve a region, workspace or credentials, it throws a plain `AnthropicException` with an actionable message. Feature-specific subclasses, `WorkloadIdentityException` among them, exist where a family of failures deserves its own type.

**Rules for new error handling.** New code draws on the existing exception types instead of adding more or throwing BCL (.NET base class library) exceptions for SDK conditions. It retains the original exception as `InnerException`, and the mapping from HTTP status to exception type stays with `AnthropicExceptionFactory`.